**Q: Here's my worry. If Claude Cowork is working while I'm stuck in a meeting and it hits a judgment call, does it just guess and send things out?**

According to Anthropic, the decisions still come to you. In its July 7, 2026 announcement of Claude Cowork on mobile and web, the company said that when Claude reaches a call only you can make, it asks, and the question arrives on your phone. You can redirect a draft in the middle of your meeting, and Claude carries on along the corrected path. On the matter of sending things out, Anthropic's wording was: "Nothing ships until you’ve reviewed and approved it."